Suppose the External Key `ekey_01AbCdEfGhIjKlMnOpQrStUv` has its config deleted through the Claude API. The caller gets status 200 and a body with three fields:

```json
{
  "id": "ekey_01AbCdEfGhIjKlMnOpQrStUv",
  "external_key_id": "ekey_01AbCdEfGhIjKlMnOpQrStUv",
  "type": "external_key_deleted"
}
```

Both `external_key_id` and the deprecated `id` repeat the `ekey_`-prefixed sample ID, while `type` reads `external_key_deleted`. This is the example success response of the Delete External Key endpoint.